**Q: I'm starting my first agent project in TypeScript. What's the package name for Anthropic's Agent SDK, and how do I add it?**

The TypeScript Agent SDK is published on npm as `@anthropic-ai/claude-agent-sdk`. Add it to your project with:

```bash
npm install @anthropic-ai/claude-agent-sdk
```

That one command usually covers everything, because the package brings along a native Claude Code binary for your platform as an optional dependency. After installing, you import the SDK's functions from the same package name, for example its primary function `query()`:

```typescript
import { query } from "@anthropic-ai/claude-agent-sdk";
```

Check that your package manager installs optional dependencies. If it skips them, the bundled binary is missing and the SDK throws `Native CLI binary for <platform>-<arch> not found`.